An `ant` CLI at a version from 1.30.0 up to, but not including, 1.34.0 meets the requirement for `ant apply` yet falls short for one kind of Claude API resource file. That kind has a very small shape: a `display_name`, an optional `metadata`, and nothing else, written as YAML. It is the vault file, kept in the `vaults/` directory. Upgrade to CLI version 1.34.0 or later before adding one to your repository.